Member and invite requests in the Admin API became available for Claude Enterprise (claude.ai) on July 14, 2026, as a beta open to all Claude Enterprise organizations. On the member side, they covered listing members, looking one up by email address, changing a member's role, and removing a member. On the invite side, they covered sending and withdrawing invites. Although the feature was in beta, these requests took no beta header.